**When to verify the PATH after installing Claude Code**

The installer for Claude Code has finished and a new terminal window is open, yet `claude --version` prints no version number. The next step depends on the error text. Verifying the PATH is the right step when the shell's complaint is about the `claude` command itself, worded as either `not recognized` or `command not found`.